**Q: If I hand the S&P Global tear-sheet skill just a stock ticker, it can work out the company itself, right?**

Yes. Step 1 of the workflow in the tear-sheet skill (S&P Global plugin, anthropics/financial-services) accepts a company name or a ticker, and a ticker alone is resolved to the full company name with an initial query, for example through the company info tool.

The company is one of up to four inputs gathered at that step. The second is the audience for the document, and Claude is told to ask when you don't specify one. Two inputs are optional: comparable companies you already have in mind, and a page length preference. Page length defaults vary by audience, and your preference overrides the default.